# Bundle Domains in the Claude Tag API

In the beta Claude Tag organization API, a Bundle is a named set of grants, such as Plugins, GitHub repositories, credentials and domains, that can be attached to Slack channels and workspaces. A Bundle Domain is the part of a Bundle that allows or blocks requests in the sessions that can use the Bundle. It is created with the Create Bundle Domain endpoint:

```
POST /v1/organizations/claude_tag/bundles/{bundle_id}/domains
```

A Bundle Domain has limits on what it governs. In an Anthropic-hosted environment, it does not apply to Claude's fetch tool, and it does not apply to API requests or Git operations on GitHub.

Allowing a named host is narrower than it may first appear. By default the allowance covers three HTTP methods: `GET`, `HEAD`, and `OPTIONS`. It also has a restricting effect, because it stops other methods that only the environment allowed. An organization that allows a named host can therefore find that a method which previously worked only through the environment's permission no longer goes through.

Blocking is not absolute either. A Bundle attached closer to the channel can override a block that another Bundle sets.

Removing a Bundle Domain uses the Delete Bundle Domain endpoint:

```
DELETE /v1/organizations/claude_tag/bundles/{bundle_id}/domains/{domain_id}
```

Deletion does not flip the rule from allow to block or from block to allow. Requests that the deleted Bundle Domain allowed or blocked are afterwards decided by what else covers them.